**Launch checklist for a recurring Claude batch job (Java SDK)**

An online store plans to caption product photos every week with the Claude Message Batches API, which runs Messages API requests asynchronously. The team confirms these items before the first run.

**Features**

1. Image input is allowed. Vision works in batches, as do tools, caching and most other Messages API features.
2. No request depends on async tools. Batches exclude both the wait tool and `status` on a `tool_result`, so any request that needs either one stays out of the job.

**Size and retention**

3. Every batch stays within 100,000 requests and within 256 MB. A week's photos that pass either cap are divided across several batches.
4. Results are collected in time. They remain available for 29 days, and the count begins on the batch's creation.

**Unsuccessful requests**

5. The result handler covers the three outcomes other than success. In the Java SDK, each one has an accessor on `response.result()`, where `response` is a `MessageBatchIndividualResponse` and the custom ID names the photo.

```java
String photo = response.customId();
response.result().errored().ifPresent(failed ->
    System.out.println(photo + ": " + failed.error().error()));
response.result().canceled().ifPresent(canceled ->
    System.out.println(photo + ": canceled"));
response.result().expired().ifPresent(expired ->
    System.out.println(photo + ": expired - resubmit"));
```

6. Errored requests are recorded with their details, which `failed.error().error()` supplies.
7. Expired requests are resubmitted, so the job keeps the inputs for each photo until a caption has been stored.